**Q: The Claude Cookbook calls `exec()` on code that Claude wrote, so I assume that's an approved pattern for my production service?**

It isn't. The recipe that does this, "Using Haiku as a sub-agent" (March 13, 2024), runs generated matplotlib plotting code with a single Python line:

```python
exec(matplotlib_code)
```

The same recipe warns that using `exec` on model-written code outside of a sandbox is not good practice, and says that it does so only for the purposes of the demo. Its guidance for production is to treat model-generated code as untrusted and execute it in a sandboxed environment. If you adapt the recipe for your service, replace the bare `exec` call with sandboxed execution.